Strange processes appear on a Linux host at a film post-production studio. That machine runs the software linking Claude to two internal servers, one for render jobs and one for asset tracking, each through its own Claude Enterprise MCP tunnel. No stolen credential has been identified, so the developer is inclined to wait.

Suspicion alone counts. An intruder suspected in a cluster or host that runs the tunnel stack (the organization's side of the tunnel) is a compromise case, and so is one suspected in an Owner's account or session. For a suspect cluster or host, the response is carried out for each tunnel that has an install there, so the studio handles both tunnels. When only an Owner's account could be compromised, each tunnel is checked first, and only one with an unknown certificate or token is archived.